**Q: My understanding is that in Claude for Government the tenant can only suggest settings, and each organization can always override them. So there's no way to actually enforce anything from the top, right?**

That understanding is mistaken. A Claude for Government tenant administrator can lock settings, and organizations in the tenant can't change a setting once it is locked. You do this on the tenant-level Config page, which you reach by going to **Settings > Config** in the tenant view of the admin portal. Setting tenant-wide defaults for product behavior and locking settings are both done on that page, so when you need a setting enforced across your organizations, locking is the feature to use.